**Design note: how Claude for Outlook behaves**

Claude for Outlook is the email part of Claude in Microsoft 365, the add-in that also runs in Word, Excel and PowerPoint. Four aspects of its behavior are worth knowing before relying on it.

**Mail is read in context.** Claude triages incoming messages with context from the rest of the user's work. When it drafts a reply, the draft reflects earlier threads, what is on the calendar, and decisions made recently.

**The user sends the invite.** Given a scheduling request such as "Find 30 minutes with the team before Thursday," Claude prepares a meeting invite that includes the attendees. The invite then waits for the user to click Send.

**An email can start a document.** Outlook is often where a piece of work begins. Suppose a client's brief arrives as an attachment, and the user says, "Open the brief in Word and start the memo from our firm template." Word launches with the attachment open and the email thread loaded in the sidebar. Because the thread travels with the attachment, Claude already knows the sender's request when the memo begins.

**Setup is separate.** Using Claude in a Microsoft 365 app requires installing the Claude add-in. Claude for Outlook has a listing of its own, apart from the setup for Excel, PowerPoint and Word. In organizations where the IT team manages add-ins, users should check with that team.